# Code Review: A Hand-Written Retry for Refused Claude Fast Mode Requests

The change under review adds a Python helper that builds the retry for a refused request. The original request uses fast mode (`speed="fast"`), and the team also plans to run the logic on Google Cloud and Microsoft Foundry.

```python
def build_retry(params, fallback_model):
    retry = dict(params)
    retry["model"] = fallback_model
    return retry
```

**Comment 1: `speed` is copied along.** The retry still asks for fast speed on whatever model is passed in. Keep `speed` only where we have fast mode on the fallback model, together with any beta it needs. For a standard-speed retry, delete the field:

```python
def build_retry(params, fallback_model):
    retry = dict(params)
    retry["model"] = fallback_model
    retry.pop("speed", None)
    return retry
```

**Comment 2: never add `speed` on a retry that uses a credit token.** Removing the field leaves the token valid. Introducing it on a request that lacked it does not.

**Comment 3: Claude Models on Google Cloud (Google managed).** Leave out the `fast-mode-2026-02-01` beta. Once `speed` is gone the retry is a standard-speed request, and that platform answers such a request with a 400 error if the beta is present. Fast mode has no need of the beta there. Moving to the SDK's fallback middleware would not avoid the problem, since its retry would resend the beta.

**Comment 4: Microsoft Foundry.** Fast mode on Foundry has its own model IDs. The `fallback_model` value should be a deployment of a different model, and one without `-fast`. The same applies to middleware entries.